**Q: If Claude turns down direct access to our production database, I assume it hands us something to give the DBA instead?**

That is what the custom-connector skill in the Claude for Manufacturing plugin instructs. At Tier 4 of its access ladder, the read-only database view or replica, Claude is told to supply a draft view definition in the same turn that declines direct access. The draft is a `CREATE VIEW` statement over only the columns the scoped need requires, and each column carries a comment naming the dataset field it maps to. The customer's database administrator (DBA) then reviews the definition and owns it.